**How do I abort if the sandbox can't start, and find out why?**

Python Agent SDK. I'd rather get an exception than have commands run outside the sandbox.

**Answer:** Add `"failIfUnavailable": True` to your sandbox settings. Without it, a failed startup check leads to commands running unsandboxed with a warning on stderr. With it, `query()` raises a `ResultError`. Wrap the `async for` loop in a `try` block and read the reason from the exception's `errors` list. Catching `ResultError` requires Python Agent SDK 0.2.140 or later.

```python
import asyncio
from claude_agent_sdk import query, ClaudeAgentOptions, ResultError

async def main():
    options = ClaudeAgentOptions(
        sandbox={"enabled": True, "failIfUnavailable": True}
    )
    try:
        async for message in query(prompt="Build and test my project", options=options):
            print(message)
    except ResultError as e:
        print(e.errors)

asyncio.run(main())
```